`allowed_tools` has no single-field successor in the current MCP connector, Claude's beta Messages API feature for remote Model Context Protocol (MCP) servers. The deprecated `mcp-client-2025-04-04` setting `"allowed_tools": ["tool1", "tool2"]` becomes an MCPToolset in `tools` that disables tools by default and enables the listed ones:

```json
{
  "type": "mcp_toolset",
  "mcp_server_name": "example-mcp",
  "default_config": {"enabled": false},
  "configs": {
    "tool1": {"enabled": true},
    "tool2": {"enabled": true}
  }
}
```

Note that `default_config.enabled` is `false` even if the old `tool_configuration.enabled` was `true`.